**Worked example: checking one organization's figures in Claude for Government tenant analytics**

A tenant administrator is preparing a report for August 2026 and wants to verify one organization's numbers, using the beta **Analytics** page in the Claude for Government tenant admin portal.

She sets the range to August 1 through August 31. In the **Organizations** list, she clears every checkbox except one, which keeps the other organizations out of both the figures and the CSV files. After clicking **Apply**, she downloads the **By organization** file.

Her first check is `period_end_utc`. The column holds midnight after the last day that the line covers, or the hour that the figures run up to if that is earlier. In her download on September 3, it shows midnight after August 31. A download made during August 31 would have shown an earlier hour, because the figures include today's usage but run one to two hours behind. Only the **This table** file always shows midnight.

Next she compares the line with the organization's Analytics API totals for the same UTC days. Requests, tokens, and any estimated spend match between the two. She doesn't treat the Analytics page in the organization admin portal as the reference, since it can show different figures.

In the report, she labels spend as an estimate for self-managed tiers, before any discount in the agreement, and states that it is not the invoice. She notes that requests and tokens include Anthropic-managed tiers as well as self-managed ones. Finally she saves the CSV file with the report, because the figures can still rise later.